**Q: If I put scripts and several docs in an Agent Skill folder, doesn't all of it get dumped into Claude's context?**

No, the files are handled differently. A complete PDF Skill might look like this:

```text
pdf/
  SKILL.md
  FORMS.md
  reference.md
  examples.md
  scripts/
    analyze_form.py
    fill_form.py
    validate.py
```

`SKILL.md` holds the main instructions and loads when the Skill is triggered. The form-filling guide `FORMS.md`, the API reference `reference.md` and the usage examples in `examples.md` load as needed. Under `scripts/`, `fill_form.py` fills forms and `validate.py` does validation. A utility script such as `analyze_form.py` is run rather than loaded into context.